`path` appears in every command that Claude sends through the Claude API's text editor tool (`text_editor_20250728`), and its value is untrusted model output. The handler, meaning the developer's code that carries out the command, picks one fixed project root and confines all file operations to it. The order matters: resolve the supplied `path` to its canonical form first, confirm that the result is still inside the root, and only then execute the command. A request whose resolved location escapes the root is rejected.